**I've estimated machined parts for years, and unstated process choices are what burn a quote. Does the claude-for-manufacturing geometry estimate show what it assumed about holding tight tolerances?**

It does, and the worked example (sample data) in the geometry estimate contract of Anthropic's claude-for-manufacturing plugin shows two places for it. The first is an operation's `assumptions` list: op 20, which mills the bore toleranced at +0.001/-0.000 in, carries `assumptions: ["bore reamed to hold KC-1"]`, where KC labels a key characteristic on the drawing. The second is the list of questions the estimator rules on at Gate 3:

```yaml
questions_for_estimator:
  - "KC-3 flatness 0.001 in on datum A: op 30 assumes it is held by facing on the VMC, no grind. Confirm against demonstrated capability."
```

That question asks whether facing on the mill can hold the flatness callout without grinding.